**If I ask Claude for something in our team's Slack channel, do only I see the answer? And does my manager get more access out of it than I do?**

The answer to both is no. Claude Tag, which is Claude working in Slack, does channel work in the open. Everyone in the channel can see what Claude does in the thread, including its checklist and its results, and any of them can reply to steer the task. Access is tied to the channel and not to the person asking. An admin sets what Claude can reach in each channel, so you and your manager get identical access when you ask there. For a personal task, use a one-to-one DM with Claude.